An escape-room company runs a hint agent on the Claude API and routes requests to more than one Claude model. The developer wants a single rule for telling the model how long the players have been waiting.

The preferred form for elapsed time is a new message. On models that accept one, that means a mid-conversation system message, which is a system message placed later in the conversation. It goes after the newest user message.

Not every model accepts such a message, so the router needs a fallback. The in-message form adds the clock at the end of the newest user message and leaves every earlier clock exactly as it was sent, which keeps the cached prefix matching.

The developer should read each target model's migration notes first, because some models read harness text inside or straight after a tool result as a possible prompt injection.